"How do I write the name of my server's tool in the allowed list?" asks Wanjiru, a backend developer at a ticketing company. She has already connected a custom server to her GitHub workflow and wants Claude to call one of its tools alongside git commands and file reading.

In the Claude Code Base Action, which runs Claude Code inside GitHub Actions, `--mcp-config` and `--allowedTools` can sit together in the `claude_args` input. The first flag supplies the MCP server configuration and the second lists the tools Claude may use. An MCP tool is written in the form `mcp__<server-name>__<tool>`, with double underscores between the parts. The action's README shows it this way:

```yaml
- name: Run Claude Code with MCP and custom tools
  uses: anthropics/claude-code-base-action@beta
  with:
    prompt: "Access the custom MCP server and use its tools"
    claude_args: |
      --mcp-config "mcp-config.json"
      --allowedTools "Bash(git:*),Read,mcp__server-name__custom_tool"
    anthropic_api_key: ${{ secrets.ANTHROPIC_API_KEY }}
```

Wanjiru swaps in her own server and tool names.